**When is self-hosting the whole Claude Managed Agents service actually the right call?**

Pick self-hosted Claude Managed Agents, where you run both the service and the sandboxes, when either of two needs applies.

The first is storage: you must keep agents, sessions and session history on your own infrastructure.

The second is the inference provider, meaning the place that model calls go. Self-hosting the service fits when those calls must go to Amazon Bedrock, Claude Models on Google Cloud (Google managed), Microsoft Foundry or your own model gateway.

One of these is enough to justify the choice. If all you need is for the agent's tools to run on your infrastructure, self-hosted sandboxes cover that while Anthropic runs the service.